Every month Grace, a finance analyst, pastes screenshots of graphs into her slides, and every month someone asks for a tweak that forces her to redo the picture.

Claude for PowerPoint removes that loop because it turns raw data into native charts and diagrams. Native means the visuals can be edited directly in PowerPoint and are not static images. Grace opens the add-in, which is generally available on Pro, Max, Team, and Enterprise plans, and asks for what each slide needs. "Create a bar chart from this data table" handles her figures. "Add a pie chart showing market share breakdown" covers the share slide. For a list of steps, "Convert these bullet points into a process flow" produces a diagram. She should review the results before finalizing the presentation.